**Q: I assumed every recurring task in Claude Code dies when I shut my laptop. Is there really no way around leaving it open overnight?**

There is a way: the `/schedule` command. Claude Code has two scheduling tools, and they differ in where the work runs. `/loop` schedules a recurring task locally on your machine. `/schedule` creates a scheduled job that runs in the cloud, so it keeps working even when your laptop is closed.

One condition applies. Scheduled cloud jobs are off by default, and your organization's policy may disable them. If `/schedule` returns "not available," your admin has likely not enabled it for your workspace. Running `/help` shows what your session actually offers.